**Q: My provisioning code checks for a 201 after creating a federation issuer in the Claude API. Is that right, and what does the new ID look like?**

Check for 200 instead. A successful call to the beta Create Federation Issuer endpoint (`POST /v1/organizations/federation_issuers`), which registers an external OIDC identity provider for workload identity federation, returns HTTP 200. The body is an object whose `type` is `federation_issuer`. Its `id` is a tagged ID beginning with the `fdis_` prefix, as in this excerpt of the example response:

```json
{
  "id": "fdis_01SDCCSbTxrXDpWc1phhtcfK",
  "name": "github-actions",
  "type": "federation_issuer"
}
```

The `name` is the slug you chose in the request, and the `fdis_` value in `id` is the issuer's tagged ID.